Lena builds software for a virtual events company. One client wants a bot that captures a meeting's sound and picture, and another wants a bot that plays its own clip into the call as though it came from a webcam. She needs a starting example for each direction.

The Zoom plugin's Linux Meeting SDK guide lists four raw media examples:

- GetRawVideoAndAudioExample subscribes to raw audio/video streams.
- GetRawVideoAndAudioAPIExample shows API-based raw data access.
- SendRawVideoAndAudioExample sends custom video/audio as a virtual camera/mic.
- SendRawVideoAndAudioWithRTMSExample handles raw data with RTMS integration.

For the capture bot, Lena reads GetRawVideoAndAudioExample, or GetRawVideoAndAudioAPIExample for API-based access. For the playback bot, SendRawVideoAndAudioExample matches, because it feeds custom media in as a virtual camera and microphone.